**Q: Which Zoom Video SDK for Web events tell me whether my own camera capture worked, and whether a video changed size?**

Two separate events cover these cases, according to the event-handling guide in the Zoom plugin for Claude. For your own camera, `video-capturing-change` reports the local video capture state in a `state` field, whose value is `'Started'`, `'Stopped'` or `'Failed'`. For size, `video-dimension-change` fires when a video dimension changes, and its payload holds `width`, `height` and `type`. The guide's examples log both payloads:

```javascript
client.on('video-capturing-change', (payload) => {
  const { state } = payload;
  console.log('Video capture:', state);
});

client.on('video-dimension-change', (payload) => {
  const { width, height, type } = payload;
  console.log('Video dimension:', width, 'x', height, type);
});
```